**The sign-out call for our colleague's missing laptop returned 200 in Claude Enterprise. Am I finished, or is there something to check afterwards?**

There's a follow-up check. Open the audit log export or the Activity Feed and look for a sign-in that happened after your first request to the Admin API's `POST /v1/organizations/users/{user_id}/sign_out` (in beta). Send the request a second time, after 5 minutes, in either of these cases:

- you find such a sign-in
- the person was signing in to an app such as Claude Code

If sending the request isn't possible, an owner can repeat the **Sign out everywhere** action in claude.ai organization settings. Warn the member beforehand, because the repeat also ends any session that they have opened in the meantime.